The current Claude lineup differs in base price per million tokens (input / output) and in comparative latency. Claude Fable 5.2 is $8 / $40 with Moderate latency, and Claude Opus 5.6 is $4 / $20, also Moderate. Claude Sonnet 5.6 is $2 / $10 and rated Fast. Claude Haiku 5.5 starts from $0.10 / $0.50 and is rated Fastest. The ratings are relative to this lineup; real latency varies with prompt length, output length, and thinking effort.